The `/content` suffix is what turns a file request in the Claude Platform Files API into a download. `GET /v1/files/{id}/content` fetches the file's actual bytes, whereas `GET /v1/files/{id}` returns metadata. It is the way to retrieve an artifact that an agent in Claude Managed Agents saved in `/mnt/session/outputs/`. The matching TypeScript SDK method returns a `Response`:

```ts
const response = await client.beta.files.download(id);
```